Strong, Possible, Poor and Unknown are the four ratings a row can receive when Claude qualifies a seller's list with the Common Room plugin. A company's name by itself is never allowed to be the basis for one. The comparison is with the ICP (who the user's company sells to, taken from the company context) or with criteria from the seller, and the one or two deciding fields must be named. This is the fit-scoring step of the prospect skill's List Mode.